Removing an org-wide installation of the Claude app is an action a Slack Enterprise Grid admin can take for the whole grid or for one of its workspaces. Claude stops responding afterward, but none of the data Claude Tag stores on Anthropic's side is deleted. To delete that data, an Owner disconnects the grid, or a workspace that has its own pairing, in the Claude admin settings.